The `--limit` flag in the command below is a cap on results, so the output holds no more than 10 members of the Anthropic organization:

```bash
ant beta:organization:users list --limit 10
```

This capping behavior applies to five Claude Admin API lists in the `ant` CLI: members, invites, workspaces, workspace members and API keys. It is an exception. Most other `ant` list commands treat `--limit` as the page size and use `--max-items` as the cap.